Four plans, Pro, Max, Team and Enterprise, plus the Claude API: those were the routes through which Claude Code users could get Anthropic's April 14, 2026 desktop release, with every user on those plans included. Anyone with the app already installed needed to update and restart it, and others could download it. The release was the redesigned Claude Code desktop app.